**Constraining Claude's reply with an ordinary Ruby hash**

A schema that is built at runtime, or taken from a file or an OpenAPI spec, needs no wrapper class in Ruby. Claude structured outputs accept it as ordinary hash data: an object type, its properties, the required names, and `additionalProperties` set to `false` on every object. The Claude Ruby SDK takes this hash under `schema`, beside `type: "json_schema"`, inside `format`, which in turn sits in the `output_config` argument of `client.messages.create`.

```ruby
schema = {
  type: "object",
  properties: { email: { type: "string" } },
  required: ["email"],
  additionalProperties: false
}

response = client.messages.create(
  model: Anthropic::Model::CLAUDE_OPUS_5_6,
  max_tokens: 1024,
  messages: [{ role: "user", content: "Extract the email: write to john@example.com." }],
  output_config: { format: { type: "json_schema", schema: schema } }
)
```